**`cma-server validate-store`: a test secret, created and removed**

`cma-server validate-store` tests the connection between a self-hosted Claude Managed Agents server and the secret manager named in its `secret_store` settings. The command writes a test secret under the configured prefix, reads it back, and then deletes it. It does all three without starting the server. Two moments call for it: before the server's first start, and after any change to a policy.

```bash
./cma-server validate-store -config /etc/cma-server/config.yaml
```